A developer of a spreadsheet formula helper copies a bucket ID from old notes into a script that links a Claude workspace to a Google Cloud Storage bucket. The Admin API rejects the request with `storage_not_attachable` in `error.details.error_code`.

In Enterprise Frontier Safeguards (EFS, beta), an External Storage is Anthropic's record of a customer-owned bucket. This code means the bucket isn't activated, or `external_storage_id` doesn't name External Storage in your organization. He corrects the ID or activates the bucket, as in this Python call, then resends the attach:

```python
client = anthropic.Anthropic()

storage = client.beta.organization.external_storage.activate(
    "estrg_01SDCCSbTxrXDpWc1phhtcfK"
)
```

If the `message` gives another reason, he contacts the Anthropic account team. A separate code, `storage_profile_mismatch`, means the bucket and workspace must have the same user profile, or both have none. Its `message` says what to do.